Samir negotiates contracts and needs a clause changed. He is unsure how much text to touch, and when starting over is justified.

For Data Processing Agreements, the dpa-review skill in the privacy-legal plugin of Anthropic's claude-for-legal repository gives Claude an order of edits. Replace a word before a phrase, as in "twelve (12)" → "twenty-four (24)". Replace a phrase before a sentence, as in "paid by the Buyer" → "paid and payable by the Buyer". Restructure a subclause before replacing the sentence, and replace a sentence before the clause. A whole clause is replaced only when the counterparty's version is so far from the team's position that surgical edits would be harder to read than a fresh draft. The transmittal must then say so, for example: "We've replaced §8.2 rather than marking it up because the changes were extensive. Happy to walk you through the delta."